**Why a Claude conversation is missing on another computer or in a copied file**

If you open a Google Doc on a second device or in a different browser, your earlier conversation with Claude will not be there, and the same is true in a copy of the file, which starts fresh. The reason is that the beta Claude for Google Workspace extension saves conversations per file in the local browser, without syncing. They return when you open Claude again in that file in the original browser, and the sidebar's Settings is the place to clear them.